# Design note: a tool-executing service on the Anthropic Python SDK

**Context.** The service executes custom tools for Claude Managed Agents sessions. A separate component holds message threads and loads its tool definitions through a lazy proxy object.

**Concurrency.** The session tool runner and the environment worker both accept `max_concurrent_calls`, added in SDK 2.16.0 (2026-12-01). Leaving it unset keeps the default of one call at a time. The three options considered were:

```python
# option unset             -> calls run one at a time
max_concurrent_calls=4     # above 1: concurrent across session threads
max_concurrent_calls=None  # no limit
```

The design uses 4. The concurrency applies to the calls of different session threads, so tool code must tolerate being run for several threads at once.

**Async tools.** SDK 2.19.0 (2026-12-09) added this feature through `status` on tool results, the `wait_20261101` tool and `capabilities.async_tools`. For Managed Agents, that release put `async_tools` on both sessions and deployments and added `permission_policy` to custom tools. The service uses these fields, which rules out earlier versions.

**Proxy objects in threads.** The lazy proxy reports `dict` as its class although it is not one. SDK 2.21.0 (2026-12-14) started comparing such objects as mappings when a thread checks `system` and `tools` on a turn, and made that check faster. An equal proxy on a later turn continues the thread instead of being refused.

**Decision.** Require version 2.21.0 or later.